The notice `Reusing high effort, the level you typed last time` appears in Claude Code when a review starts without an effort level and an earlier one, possibly from a previous session, was typed as `/code-review high`. Any typed level from `low` through `max` is remembered this way. With none ever typed, `/code-review` falls back to the current effort of the session. Two kinds of run leave the remembered level unchanged: non-interactive `-p` runs, whatever level they pass, and `ultra` cloud reviews, which also ignore the remembered level.